Giving a Claude Code mod (a hook-based plugin) its own slash command can be done with two hooks: registration from `session.start` and handling in `command.run`. A keyboard-driven review interface can be built as a `Pane` with `Button` elements and hotkeys, with the `AbovePrompt` band above the prompt as a fallback. The `/replay` command and pane of Replay Theater, in anthropics/claude-code-playground, show both patterns, although its fallback to the band has not been tested.

```text
session.start   registers /replay
command.run     handles /replay
```